**Q: I'm new to Claude Code. How do I stop Claude from using certain tools, and what names do I write in the config?**

Claude Code gives you three places to control which tools Claude can use and when it asks you first: permission rules in your settings, hooks, and a subagent's tool list. In all three, you identify a built-in tool by its tool name. Names such as `Bash`, `Edit`, `Read` and `Agent` are the exact strings that go into permission rules, subagent tool lists and hook matchers. A rule about shell commands therefore refers to `Bash`, a hook matcher for file edits refers to `Edit`, and a subagent's tool list names file reading as `Read`. Copy each name exactly as it is written.